**One busy project can't be listed**

*Question:* Single project in `project_ids[]`, valid ID, still a 400 about too many sessions. Compliance API. Options?

*Answer:* You've hit the 5,000-session ceiling. When the projects named in `project_ids[]` on the Claude Compliance API's `GET /v1/compliance/apps/sessions/remote` (remote sessions run in the cloud) together hold more than 5,000 sessions, the response is a 400 `invalid_request_error` saying they have too many sessions to list by project.

With several projects, you can send fewer per request. With only one there is nothing to trim, and the message's second sentence starts with `List without project_ids[]`. Drop the filter and match on each session's `claude_project_id` in your own code. The unfiltered list leaves out some sessions, so account for that gap.